Once a claim chart or element chart is finished, the choice of what to do next belongs to the lawyer, who picks from a set of options that Claude tailors to the chart just produced. Five default branches serve as a starting point without locking anything in: draft the X, escalate, get more facts, watch and wait, something else. This is the next-steps decision tree from CLAUDE.md `## Outputs`, which ends a run of `/claim-chart` in Anthropic's claude-for-legal `litigation-legal` plugin.